After a merger, a beverage distributor has three internal Claude tools: route planning on Amazon Bedrock, demand summaries on Claude Models on Google Cloud (Google managed), and a contract finder on Claude Platform on AWS. The developer consolidating them assumed that both AWS-related tools would request Anthropic's safeguards program the same way.

The platform decides the route to Enterprise Frontier Safeguards (EFS), which is in beta. On Amazon Bedrock, access comes through AWS. On Claude Models on Google Cloud (Google managed), it comes through the Anthropic account team, or the Anthropic sales team at https://claude.com/contact-sales if no account team exists. The contract finder takes the third route, an application in the Verification Portal, Anthropic's site for applying to programs. That portal serves Claude Platform, Claude Platform on AWS and Claude Models on Google Cloud (Anthropic managed).